**What each image source type carries**

`base64`, `url` and `file` differ in what the Claude Messages API request contains for an image. With `base64`, the request holds the encoded image data itself. With `url`, it holds the web address at which the image is found. With `file`, it holds a reference to an image that was uploaded through the Files API. All three are source types, the values that tell the API how a picture in a message is being supplied, and a developer picks one of them for each image.